Which AI agents and sessions exist in a Claude Enterprise environment, and what identities, permissions, and integrations do they have? One integration built on the Claude Compliance API answers both parts of that question: WithWings. It performs the discovery across the environment and produces the mapping, drawing on the Compliance API, which gives security platforms access to Claude activity data. A WithWings setup guide describes how to connect it.